`rt-tokio` is a Cargo feature of the Anthropic Rust SDK (the `anthropic` crate, in public beta) with two jobs. It runs timeouts and retry delays through tokio's timer, and it enables the methods that upload from a file or download to a file. The `reqwest` feature, which supplies the default HTTP client, enables `rt-tokio`. Since the default `rustls` feature in turn enables `reqwest`, a default install has it.